A coworking space's booking assistant, written in Python, serves hundreds of members with the same house rules. Savings appear only when one member asks twice, never between members.

```python
system = f"Member {user_id}. {HOUSE_RULES}"
tools = build_tools(user)
```

Both lines defeat sharing in Claude API prompt caching, which matches on the exact bytes of the prompt prefix. The f-string puts a user ID into the system prompt, creating a per-user prefix, and a session ID would do the same. The second line matters whenever the tool set varies by member: tools render at position 0, ahead of `system` and `messages`, so nothing caches across users.

Give every member the same tool list, sorted by name, and a system prompt containing only `HOUSE_RULES` with `"cache_control": {"type": "ephemeral"}` on its last text block. The member's ID and plan then travel in `messages`, after the last breakpoint.